Checking AI Companion from an iOS app that embeds Zoom meetings begins with obtaining a controller and continues with three queries. The Swift example in the partner-built Zoom plugin for Claude tests whether AI Companion is on with `isAICompanionEnabled()`, lists features with `getAvailableFeatures()` cast to `[MobileRTCAICompanionFeature]`, and tests Smart Summary with `isFeatureAvailable(.smartSummary)`. The controller comes from `getInMeetingAICompanionController()` on the meeting service, which the Zoom Meeting SDK supplies through `MobileRTC.shared().getMeetingService()` after `import MobileRTC`.

```swift
import MobileRTC

guard let meetingService = MobileRTC.shared().getMeetingService(),
      let aiController = meetingService.getInMeetingAICompanionController() else {
    return
}

let isEnabled = aiController.isAICompanionEnabled()
print("AI Companion enabled: \(isEnabled)")

if let features = aiController.getAvailableFeatures() as? [MobileRTCAICompanionFeature] {
    for feature in features {
        print("Feature: \(feature.rawValue)")
    }
}

let hasSummary = aiController.isFeatureAvailable(.smartSummary)
```